**Advisor, tool search, compaction: ZDR and HIPAA status?**

*Advisor tool, tool search, threshold compaction in the Claude Messages API. Eligible for what?*

All three are eligible for zero data retention (Legacy ZDR and Enterprise Frontier Safeguards ZDR), and none is eligible for HIPAA readiness.

- **Advisor tool** (`advisor`): the advisor model's output comes back in the API response, and nothing is stored server-side afterward.
- **Tool search tool** (`tool_search`): Anthropic runs it server-side, searching the request's tool definitions in memory on each call. Nothing is stored after the response.
- **Threshold compaction** (`context_management`): server-side compaction results are returned and round-tripped statelessly through the API response.

Storing nothing doesn't make a feature HIPAA eligible, and you shouldn't rely on the API to block these under HIPAA readiness.